**Two names to collect from Microsoft Foundry**

Note your resource's hostname and your deployments' names before connecting a self-hosted Claude Managed Agents server to Microsoft Foundry. From `my-resource.services.ai.azure.com`, only the leading part, `my-resource`, goes into `resource`. Deployment names matter because the server sends the model ID as the deployment name. A `claude-opus-5-6` deployment named `team-a-opus` therefore needs an entry under `model_id_overrides`.

```yaml
inference:
  provider: foundry
  foundry:
    resource: my-resource
  model_id_overrides:
    claude-opus-5-6: team-a-opus
```